Suppose a customer writes to an app's support team with a question about an email, a spend cap, or an approval page. Those three items are what customers encounter when an application uses Linked billing, a feature of Claude Platform OAuth. The developer's reason for studying them is practical: familiarity with the customer's view is what makes it possible to help. Because Claude Platform OAuth is prerelease software offered as a Beta Service, it might not suit production use, and its behavior, parameters, and endpoints are subject to change while the beta lasts.